**Resources in MCP: data that a person attaches**

An MCP server can offer a piece of data, such as a document, as a *resource*. Claude Code and the Claude app both list an MCP server's resources in a menu, and a person picks one from that menu to attach it to a message.

Consider a company whose MCP server lets staff book meeting rooms by asking Claude. The company is planning a spring workshop, and each talk needs a room. The agenda, with the start and end time of every talk, is kept by the event planners in the company's booking system. Claude needs that agenda before it can book anything, and there are two ways to supply it.

One way is an MCP tool that fetches agendas. With a tool, Claude decides when to make the call. The other way is a resource, which leaves the choice with the person. A resource is the better fit here, because whoever is booking the rooms already knows exactly which document Claude needs and can hand it over.

In Claude Code, the person types `@`, and the MCP server's resources appear in a menu beside their files. They select the spring workshop agenda and write "Book a room for each talk."

Attaching the resource starts a short exchange. Every resource has an address, and Claude Code asks the MCP server for the resource at that address. The server runs the function behind the resource and replies with JSON holding three fields: `uri` for the address, `mimeType` for a standard label of the data's format, and `text` for the content. The agenda arrives together with the message, so Claude knows when each talk starts and ends and can book the rooms.